After building your own Claude Enterprise MCP tunnel images for a forward proxy, direct the Helm chart to each one. Create a pull Secret ahead of the deployment and list it under `imagePullSecrets`. In `values.yaml`, reuse the existing `gateway` and `tunnel` keys, and confirm in the rendered chart that the images carry your digests. The `repository` and `digest` of `tunnel-gateway` belong under `gateway.image`, and those of `tunnel-client` under `tunnel.client.image`.